**Slow token revocation on an older Claude Desktop**

When a device keeps its Microsoft Graph access until a one-hour token expires, even though the local Microsoft 365 connector's entry is configured for Continuous Access Evaluation, the app version is one thing to check. Claude Desktop on 3P releases earlier than 1.49585.0 always request standard one-hour tokens for this connector, so revocation waits for expiry. Those releases ignore the entry's `continuousAccessEvaluation` field, which works only from 1.49585.0 onward.